Deny, as the `evaluated_permission` of an `agent.custom_tool_use` event in Claude Managed Agents, has no branch of its own in a TypeScript streaming loop. The server answers a denied call itself, so the client skips the tool and sends no `user.custom_tool_result`. The switch simply finds no matching case and the loop moves on to the next event:

```typescript
case "agent.custom_tool_use":
  switch (event.evaluated_permission) {
    case "allow": /* run, then send the result */ break;
    case "ask": /* confirm, then run if approved */ break;
  }
  // On deny, do nothing: the server answers the call itself.
  break;
```